**Background note: who made Teaching AI Fluency and why**

Teaching AI Fluency, offered on Claude Academy, came out of a long partnership between Anthropic and two professors. Rick Dakan is from Ringling College of Art and Design, and Joseph Feller is from University College Cork. The course is based on The AI Fluency Framework by Dakan and Feller, and it draws on their experience of training fellow educators and teaching the framework to their own students.

Anthropic's stated reason for the partnership is that responsible AI development and engagement cannot be fully addressed by any single discipline or viewpoint. It therefore worked with educators who bring complementary expertise.

A second influence was an earlier course, AI Fluency: Framework & Foundations. The feedback and questions that it raised fed into Teaching AI Fluency, which takes up the matter of how an educator can apply the framework to their personal teaching practice. The result equips academic faculty and instructional designers to teach and assess AI fluency where an instructor leads the learning. It extends the 4D AI Fluency Framework with strategies in three areas: assessment, assignment design, and discipline-specific application.

For anyone recording credits, the details are these:

- **Copyright:** 2025, Rick Dakan, Joseph Feller, and Anthropic
- **License:** CC BY-NC-SA 4.0
- **Basis:** The AI Fluency Framework by Dakan and Feller
- **Support:** provided in part by the Higher Education Authority (Ireland), through the National Forum for the Enhancement of Teaching and Learning